`memory_version_id` is a field of a Claude API memory object (beta) that holds a `memver_...` value. It identifies the memory version that contains the memory's current content. Memory versions carry no flag that marks the latest one, so an application finds the current version by comparing each version's ID with the memory's `memory_version_id`.